**Is the simple custom tool streaming loop enough for real users?**

*My TypeScript client for Claude Managed Agents opens one stream with `client.beta.sessions.events.stream`, awaits each custom tool inline, and sends the result. It works in demos. What breaks?*

That basic loop doesn't handle a dropped stream or a restart of your process, and it stops on a tool error or a failed send. Anthropic's reference custom tool loop handles all of these. It keeps each call's state from the session's own events, so it can reconnect or restart, and it answers calls side by side and retries failed sends. Start from it for a client that real users depend on, if a call can need approval or take over 325 seconds. It requires `@anthropic-ai/sdk` 1.19.0 or later.